**`match.audience` (Claude API federation rules)**

The optional `match.audience` field of a Claude API federation rule is an exact match against the JWT's `aud` claim. When `aud` is an array, a match on any element is enough. The field accepts up to 1024 characters. Omitting it does not switch off the audience check: the JWT's `aud` must still equal Anthropic's expected audience for the issuer. Setting `audience` overrides that default.